`memory_sync_interval` (TypeScript `memorySyncIntervalMs`, Go `MemorySyncInterval`) is an `EnvironmentWorker` option for self-hosted Claude Managed Agents sandboxes (beta). It sets the shortest time allowed between two memory store syncs while a session runs. The default is 15 seconds and the lowest accepted value is 5 seconds. Ten seconds is written `10` in Python, `10_000` in TypeScript, and `10 * time.Second` in Go. Lowering it shrinks the period in which another session sees stale memories, but produces more memory store requests.